`DEFAULT_VERSION` is no longer defined on two client classes of the Claude API Ruby SDK. The release that uses API version `2026-10-21` removes both `Anthropic::VertexClient::DEFAULT_VERSION` and `Anthropic::BedrockClient::DEFAULT_VERSION`. Ruby code that reads either constant needs to stop doing so as part of the upgrade from API version `2023-06-01`.

```ruby
# Removed in the release for API version 2026-10-21
Anthropic::VertexClient::DEFAULT_VERSION
Anthropic::BedrockClient::DEFAULT_VERSION
```